**Steering Claude Tag mid-thread**

Steering is how you guide Claude Tag while a task is in progress in Slack. Write your reply in the same thread where the task is running. After Claude has started working in that thread, another `@Claude` mention is unnecessary. A plain reply is enough for a status check, a change of plan, or a request to save the work done so far.